The `display` value, which controls what Claude's thinking blocks show, also affects whether a Claude API stream includes token estimates from the `thinking-token-count-2026-05-13` beta header. For Claude Opus 5.6 and Claude Sonnet 5.6 the choice makes no difference: `estimated_tokens` values come with any `display` value. Every other model has one exception, `"summarized"`, which yields no estimates. On those models, values such as `"omitted"`, `"updates"`, and `"titles"` do produce estimates in `thinking_delta` events.